**Q: Why did adding one specific Sonnet version to `availableModels` in Claude Code make the other Sonnet models disappear? I still have `"sonnet"` in there!**

A specific entry switches off the wildcard for its family. Within the effective `availableModels` list, the one Claude Code ends up applying, any entry that names a particular model in a family disables that family's wildcard entry. It makes no difference whether the specific entry is a version prefix or a full model ID.

```json
{
  "availableModels": ["sonnet", "claude-sonnet-4-5"]
}
```

With this list, `"sonnet"` no longer opens up every Sonnet model. Users can pick only the model IDs that `claude-sonnet-4-5` matches. To keep other Sonnet versions selectable, list them too.